**The `repl` tool in Claude Science transcripts**

`repl` is the tool through which Claude Science runs code, and that code is what calls connectors (MCP servers). In a Compliance API local session transcript (Claude Enterprise), each connector call appears inside a `repl` `tool_use` block's `input`, for example:

```
host.mcp("<server>", "<tool>", ...)
```

Connector output shows in the matching `tool_result` only where the code printed it. To monitor connector use, parse the `input` string and match on its code rather than on a tool name. Pass `tool_use_input_max_bytes=-1` so the 10,000-byte default doesn't cut the code before the call appears.